Picture two bad outcomes for a `get_weather` tool that your code runs for the Claude API. In the first, Claude supplies a good `location`, but the weather service can't be reached because of a network error. In the second, the tool can't be used properly at all, because Claude's call lacks the required `location` parameter. One problem lies in execution and the other in the call itself, yet a single flag reports either: reply with a `tool_result` block for that call and set `is_error` to `true`.